**In the desk_agent Acme manual, when one part's labor time already includes another part's labor, that second line gets thrown out entirely, correct?**

Only its labor goes unpaid; the part is still paid. Under step 9.4 of the fictional Acme Insurance manual in Anthropic's desk_agent eval, if a line that survives the area and duplicate checks has entries in the Appendix A catalogue column "Book hours include the labor for", no labor is paid on those catalogue numbers anywhere on the estimate. The part price is the lower of the billed price and the Appendix A list price. Ordinary labor is the lower of billed and book hours, times the lower of the shop's rate and the cap for the shop's state and that labor type.